**Decision guide: does the account restriction on Claude Haiku 5.5 thinking blocks affect an application?**

Claude Haiku 5.5 has adaptive thinking on by default, so its responses can contain `thinking` content blocks even when the request never mentions thinking. These blocks are bound to their origin. They work in the account that produced them, or in an account linked to that one, and nowhere else. Three questions settle whether an application has to change.

**Does the application store conversations and replay them later?** Replaying means sending a saved conversation back to the Claude API. If the application never does this, the restriction has no effect on it.

**Is a stored conversation ever replayed through a different account?** An application that produces and replays everything through a single account can stop here. The rule is relevant only where saved conversations are sent through an account other than the one they came from.

**Is the other account linked to the producing account?** Thinking blocks from Claude Haiku 5.5 also work in a linked account. In an account that is neither the producer nor linked to it, they don't work.

| Situation | Action |
| --- | --- |
| No stored conversations | None |
| Replay through the producing account | None |
| Replay through a linked account | Blocks work there |
| Replay through any other account | Send each conversation through the account that produced it |

For the last row, the decision is made one conversation at a time, since each one goes back through its own producing account.